A report on who gained or lost a plugin in a Claude Enterprise organization draws on more than one Compliance API Activity Feed event. Shares given in claude.ai arrive as `role_assignment_granted`, and withdrawn shares arrive as `role_assignment_revoked`. Setting or removing an installation setting arrives under a different event that must be matched to the plugin by `name` plus `marketplace_id`, because it does not use the plugin's `id`. That event is `plugin_installation_preference_updated`.